**A secret shown once, beginning with `sk-ant-api01-`**

The full secret appears on screen a single time, so it has to be copied into a secrets manager right away. It is produced in the Keys section of Organization settings > API, where the key gets a name and a set of scopes. One key may mix scopes belonging to different APIs, such as `read:spend_limits` next to `read:analytics`. Nobody but the Primary Owner of the Claude Enterprise parent organization can do this. The result is an Admin API key for the Claude Enterprise Admin API, a public beta that requires an Enterprise plan with usage credits enabled.